**Q: My understanding is that `tres-rollup-review` in the TRES Finance plugin only runs behind the scenes when `tres-rollup-rules` creates something. Is that right?**

Only partly. In the TRES Finance plugin for Claude Code, `tres-rollup-review` has two modes. It does act as a pre-create quality gate that `tres-rollup-rules`, the rule-discovery skill, invokes before new rollup rules are made. It also runs standalone, to review submitted or existing rollup rules in the PENDING state.

The skill computes the exact sub-transaction impact of a rollup rule, with every filter applied, by using `subTransactionRollupRulePreview`. It flags three kinds of trouble: zero-match rules, overlap, and config problems.